Relocation consultant Devon prepares short briefings for clients who are moving to a new city. His requests are broad, such as an overview of local sports or a rundown of a city's strengths, and today he condenses long articles by hand.

For requests like these, the Claude Cookbook notebook "Multi-document agents" (March 2, 2024) gives each document's agent a `summary_tool`. The notebook is written in Python with LlamaIndex and Claude Opus 5.5 (`claude-opus-5-5`), and each city has a `ReActAgent` that picks between tools. The `summary_tool` wraps a query engine over a `SummaryIndex`:

```python
summary_index = SummaryIndex.from_documents(city_docs[wiki_title])
summary_query_engine = summary_index.as_query_engine()

QueryEngineTool(
    query_engine=summary_query_engine,
    metadata=ToolMetadata(
        name="summary_tool",
        description=(f"Useful for summarization questions related to {wiki_title}"),
    ),
)
```

Two sample queries took this path. "Summarize about the sports teams in Boston" went to the Boston agent, "Give me a summary on all the positive aspects of Chicago" went to the Chicago agent, and both agents called `summary_tool`.